An owner whose books, card spending, storefront and payroll live in different systems can bring them into one month-end close without changing its steps or its final packet. Shopify covers settlements. NetSuite, Xero, MYOB and Zoho Books serve as ledgers. Ramp and Expensify add card and expense detail, while Gusto and QuickBooks Payroll add payroll totals. The mapping for these systems is kept in `reference/v2_sources.md`, a reference file of the `month-end-prep` skill in Anthropic's small-business plugin, found in the anthropics/knowledge-work-plugins repository on GitHub.